`permissionDecision: 'defer'` drops any modified input that a Claude Agent SDK `PreToolUse` hook returns with it. A `PreToolUse` hook runs before a tool call and can rewrite the tool's arguments through `updatedInput`, but the two values should not be paired. To keep the rewrite, leave `permissionDecision` out, or return `'allow'` or `'ask'`. This TypeScript return loses its change:

```typescript
// Avoid: 'defer' drops updatedInput
return {
  hookSpecificOutput: {
    hookEventName: "PreToolUse",
    permissionDecision: "defer",
    updatedInput: { command: "new command" }
  }
};
```